A founder running a translation startup keeps tasks in one app, team messages in another and customer numbers in a third. She wants them to work together but dreads wiring them up and fixing the links when they break. Anthropic's "The founder's playbook: Building an AI-native startup" points to Claude Cowork for this problem in its discussion of workflow automation. According to the playbook, Claude Cowork integrates with the interconnected systems a startup runs on, such as its project management tool, its communication stack and its data sources, without needing someone to build and maintain those integrations. The playbook calls this point crucial and notes who would otherwise do the work: in what it terms Day Zero startups, that someone is almost always the founder.